**Q: I opened the "How We Claude Code" workshop expecting phase 1 to be a long, elaborate prompt with a template for the spec. Is that what's in there?**

No, the request is a single sentence. The file is `how-we-claude-code/phase-1-exploration/PROMPT.MD` in Anthropic's GitHub repository anthropics/cwc-workshops. Below its copyright and license comments, it reads:

```
I want to build a bill-splitting app, can you help me brainstorm with me on who the audience is, and then interview me in-depth using the AskUserQuestion tool about what to build, focusing on  pulling out any ambiguities to create a spec.
```

The user states an open-ended idea, a bill-splitting app, and asks Claude for help turning it into a spec, meaning a written product specification. Phase 1 ships as a prompt only, so you run it yourself to reproduce the spec.